**We have a coding agent, a ticket classifier and a support chatbot, all running without thinking today. Can we migrate the lot to Claude Sonnet 5.6 in one go?**

Move two of them and test the third first. For code that ran without thinking, the recommendation depends on the workload. Coding, agent and document workloads should move to Claude Sonnet 5.6, and so should classifiers, which covers your agent and your ticket classifier.

Chat and support is the exception. Thinking can't be disabled on Claude Sonnet 5.6 and it takes time, so replies can start later than your users are used to. Try the chatbot at `low` effort (the `effort` value in `output_config`) and see how soon replies begin before committing. Raise `max_tokens` as well: about 16,000 more for the agent, and about 1,024 more for each of the other two.